# Review comments on a draft Claude Tag onboarding guide

The draft introduces teammates to Claude Tag, Claude working in Slack. Five statements need correcting.

**Draft:** "Ask an admin for a Domains entry before Claude can search the web."
**Comment:** No entry is needed. Web search is Anthropic's built-in tool and runs on Anthropic's servers, outside the channel's sandbox. Search requests travel as the session's model traffic does, and the rules of Agent Proxy, the sandbox's network boundary, don't cover them.

**Draft:** "Any page Claude cites is a page it can open."
**Comment:** A search hands Claude content from matching pages, which it can read and cite. Opening the URL is a fetch from the sandbox and needs an allowed host, whether the link came from a search or from a user. Claude may quote a page and still be unable to open it.

**Draft:** "The web search capability setting in our claude.ai admin settings controls search in Slack."
**Comment:** That setting governs claude.ai chat. It doesn't govern Claude Tag sessions in channels or in direct messages (DMs).

**Draft:** "All Claude Tag usage is charged to the organization."
**Comment:** Channel usage bills to the organization. A one-to-one DM, which runs on the user's connected Claude account, bills to that user's seat instead of the organization's service key.

**Draft:** "Open pull requests from a DM to get your own name on them."
**Comment:** The Claude GitHub App authors pull requests from DMs just as it does from channels, so the history shows one author either way. The difference is access: a DM reaches only repositories connected on the user's own account.